`text` blocks may share a `role: "system"` message with `tool_addition` or `tool_removal` blocks in the Claude Messages API's beta mid-conversation tool changes. One message can therefore deliver a new instruction along with a change in available tools, effective from that position onward. Two limits apply: the message must satisfy the usual placement rules for mid-conversation system messages, and it can't directly follow a paused turn. A beta header such as `inline-tools-2026-09-15` and a supported model such as `claude-opus-5-6` are needed.

```json
{
  "role": "system",
  "content": [
    {"type": "text", "text": "Weather lookups are now available."},
    {"type": "tool_addition", "tool": {"type": "tool_reference", "name": "get_weather"}}
  ]
}
```